**A closed tab is gone from my inventory, so how does Claude get told which one was closed? And should I validate that ID?**

The name comes from Claude's request, not from your inventory. In the browser use tool (`browser_toolset_20260801`) on the Claude API, `close_tab` renders as `Closed tab {tab_id}` and `switch_tab` as `Switched to tab {tab_id}`, and the API takes the value from that call's `input.tab_id`.

Since the input ends up in result text, validate it first. It must be non-empty, no longer than 4,096 characters, and free of control characters (newlines included) and Unicode line or paragraph separators. When Claude's `tab_id` fails any of those checks, reply with an error result (error text and `is_error: true`) instead of a `browser_state` block, the structured tab report you would send on success.